**Q: I have my evaluation scenarios ready for an Agent Skill. How much should I write in the first version, and what do I compare results with?**

Write as little as will do the job, and compare against a baseline. The baseline is Claude's performance without the Skill, so measure that before adding instructions. Then create minimal instructions: just enough content to address the gaps you identified (the failures or missing context seen when Claude worked without a Skill) and to pass the evaluations. From there, each iteration has three parts. Run the evaluations, compare the results against the baseline, and refine the Skill. There is not currently a built-in way to run these evaluations, but you can create your own evaluation system.